**Front matter of the `install-cli` skill**

The SKILL.md file for `install-cli`, a skill in the Claude Security plugin for Claude Code, opens with front matter, the block of fields between two `---` lines at the top of the file. It has three fields, and the last one sets `disable-model-invocation` to `true`:

```yaml
---
name: install-cli
description: "Write the claude-security command to ~/.local/bin, to run a scan by name from your shell."
disable-model-invocation: true
---
```

The file is in the GitHub repository anthropics/claude-plugins-official.